Hana, a graduate student, connects Claude Desktop over SSH to her lab's compute node. As the session opens, she sees a notice with her plugin's name and the node's name in this form: `<plugin> runs without its hooks on <host>`. The notice also suggests something to do. Meanwhile, the plugin's automatic steps aren't firing.

The message means that Claude Desktop copied the plugin to the remote machine without its hooks, and omitted hooks don't run in SSH sessions. When the message comes with a step to take, the fix has two parts. Hana first carries out the step that the message gives. She then starts a new session so that the plugin's hooks can run.

If her organization relied on that hook to block actions, she would ask her administrator to define the hook on the remote machine.